Before sending a newsletter, a technology writer has to decide how to attribute remarks from a talk hosted on claude.com by a Shopify executive. He wonders whether he can present what is said there as Anthropic's position, since the event appears on Anthropic's site.

He cannot. The talk, "Engineers, agents, and Black Friday: what Shopify learned at peak," is part of the Guest Lecture Series on Engineering Leadership, and its listing carries this statement: "The speaker's views are their own and don't represent Anthropic." The speaker is Farhan Thawar, VP and Head of Engineering at Shopify. The writer should therefore credit opinions from the December 3, 2026 session to Thawar, name the Guest Lecture Series on Engineering Leadership as the setting, and avoid describing those opinions as Anthropic's.